**I assumed the pdf-viewer plugin in the Claude marketplace has just two tools, one to display a PDF and one to save it. Is that the whole set?**

No, those are two of nine. The listing for pdf-viewer, a plugin in the Claude marketplace on claude.com for reading, annotating and interacting with PDF files, does include `display_pdf` and `save_pdf`. Seven more tools appear beside them. Four of these are `list_pdfs`, `interact`, `read_pdf_bytes` and `poll_pdf_commands`. The remaining three all begin with `submit_`, namely `submit_page_data`, `submit_save_data` and `submit_viewer_state`.

In the order that the marketplace shows them, the nine pdf-viewer tools are:

```
list_pdfs
display_pdf
interact
read_pdf_bytes
save_pdf
poll_pdf_commands
submit_page_data
submit_save_data
submit_viewer_state
```